**Telling a failed DNS lookup from a missing proof record**

A check of whether an organization controls a domain name it added can end without proof in two ways. If DNS answers usably but the proving TXT record is absent, the Compliance API reports `not_proven`. If no usable DNS answer arrives, it reports `could_not_check`, and no conclusion about control of the name follows. Finding the record yields `proven`, and `unspecified` is also possible. These are the values of `result` on the `claude_directory_domain_checked` activity in `GET /v1/compliance/activities`.